# One union, three outcomes: multiagent roster entries in Claude API Go SDK v2

The beta Managed Agents types in the Go SDK represent a choice between variants as a union struct with one `Of...` field per variant, often with a constructor function for each. Go SDK v2 (API version `2026-10-21`) turned required one-value `Type` fields into constants, and the multiagent roster constructors show what that did.

| Roster variant | Constructor in v2 | Field name in the latest version |
| --- | --- | --- |
| Agent | Kept, without `type_` | `OfBetaManagedAgentsAgent` |
| Advisor | Kept, without `type_` | `OfBetaManagedAgentsAdvisor` |
| Self | Removed | `OfBetaManagedAgentsMultiagentSelf` |

**Agent and advisor.** `BetaManagedAgentsMultiagentRosterEntryParamsOfBetaManagedAgentsAgents` and `BetaManagedAgentsMultiagentRosterEntryParamsOfBetaManagedAgentsAdvisors` survive with one argument fewer. The latest Go SDK also trims the final `s`, so the names end in `Agent` and `Advisor` like their fields. Older v2 releases retain it.

**Self.** `BetaManagedAgentsMultiagentRosterEntryParamsOfBetaManagedAgentsMultiagentSelfs` accepted nothing except `type_`, so it is gone. Point the union's field at an empty struct. Three other constructors met the same end: `BetaOutputBehaviorParamOfCreateNew`, `BetaManagedAgentsCredentialNetworkingParamsOfUnrestricted`, and `BetaManagedAgentsEventParamsOfUserInterrupt`, whose replacement shows the pattern:

```go
anthropic.BetaManagedAgentsEventParamsUnion{
	OfUserInterrupt: &anthropic.BetaManagedAgentsUserInterruptEventParams{},
}
```

Because the self variant is now set by field name, spelling matters. It is `OfBetaManagedAgentsMultiagentSelfs` in older v2 versions and `OfBetaManagedAgentsMultiagentSelf` in the latest. Three more fields without a v2 constructor lose a stray `s` in the latest version: `OfBetaManagedAgentsAgentWithOverridess` becomes `OfBetaManagedAgentsAgentWithOverrides`, `OfBetaManagedAgentsModelConfigsEffortBetaManagedAgentsEffortLevel` becomes `OfBetaManagedAgentsModelConfigEffortBetaManagedAgentsEffortLevel`, and `OfContainers` becomes `OfContainer` in beta unions. `MessageCreateParamsContainerUnion` still uses `OfContainers`. When Go says `undefined` or `unknown field` for one of these, try the other spelling.